Claude Code has just changed forty files in Amara's mobile app. With the changes shown beside the conversation, she can't see the bottom of the file list, and the tests she knows were updated aren't in it.

She is using the diff panel, opened with `/diff` (fullscreen rendering, a git repository, at least 110 columns, Claude Code v2.1.287 or later). Clicking a file's row jumps to that file, and the mouse wheel scrolls the panel. When the file list itself is too long to fit, `Alt+Up` and `Alt+Down` scroll it, as do `Ctrl+Up` and `Ctrl+Down`.

The missing tests are left out by design. The list skips test files and generated files, and it collapses changes from before this session into one line at the bottom. Clicking either count line expands it, so Amara clicks the one for skipped files to reveal her tests.